The instructions in `SKILL.md` are the second mandatory part of a custom Claude skill's required file, the first being its YAML frontmatter with the skill's name and description. They are written in markdown and give Claude clear guidance, examples of usage, and any constraints or rules that apply. Keeping the instructions under 5,000 tokens is recommended.